**Central configuration with no MDM profiles and no server**

Suppose an IT team wants central control over how Claude Desktop uses third-party inference, but doesn't want to maintain MDM profiles or run its own server. If its users can sign in to the app with Claude accounts tied to their work email addresses, the delivery model that matches is the Enterprise Admin Console for Claude Desktop on third-party (3P). The organization has to be provisioned, which the team arranges through its Anthropic representative.